**Quick architecture question: does Enterprise Frontier Safeguards exist for Claude on Google Cloud's Agent Platform, and whose storage does it rely on?**

It does exist there, as a beta. Enterprise Frontier Safeguards (EFS) on Agent Platform relies on storage that belongs to you: Cloud Storage buckets inside your own Google Cloud project. Those buckets receive copies of the prompts and responses that EFS covers, and the copies are encrypted.

Note the word "covers." EFS applies only to the endpoints and models named in the setup guide that your Anthropic account team provides, and batch prediction is excluded. EFS also must not be used for traffic containing protected health information (PHI).